**`gh couldn't say where the pull request's head and base stand`**

This message means that Claude Code refused one of Claude's pushes during a watch, which is Claude's ongoing work on a pull request after `/ship` or `/steward`. The GitHub CLI's own error is visible when you run this in your shell:

```bash
gh pr view
```

In Claude Code versions before v2.1.331, one cause is a GitHub CLI older than 2.63. Check the installed version with `gh --version`, update the CLI if it's older, and then type `/steward` to start the watch again.